**Q: How long does CVP review take?**

It depends on what you applied for in Anthropic's Cyber Verification Program (CVP). The targets are:

- **Defense Access** (defensive work such as incident response): two days.
- **Red Team Access** (authorized penetration testing and red teaming): two weeks, though reviews are currently taking longer because of high demand.
- **Specialized Access** (authorized testing of critical infrastructure): no set target. It takes longer than Red Team Access because Anthropic reviews every organization in depth in collaboration with the US government.
- **Managed service or constrained product** (offerings for your customers): about one week.

These are targets, and a review can run past them without any action needed from you.